**Which agents miss out on a substitute answer?**

On a self-hosted Claude Managed Agents server using `anthropic` (the Claude API), a request turned down by a safety classifier can normally be picked up by a different Claude model, because the server asks for this server-side fallback by default. One group of agents is excluded from the default: those that fix the region where their inference runs. You can recognize them by the `inference_geo` field, spelled `inferenceGeo` in the Java and PHP SDKs and `InferenceGeo` in C# and Go.